**`counterfactual_cost` and cache pricing multipliers**

`counterfactual_cost` is a Python helper in the Claude Cookbook orchestrator-pattern notebook that re-prices a Managed Agents thread's tokens at a chosen model's rates. It bills 5-minute cache writes at 1.25x the model's input rate and 1-hour cache writes at 2x. Cache reads use each model's own cache-read rate. `PRICES` maps model ids to dollars per million tokens.

```python
def counterfactual_cost(u, model):
    p = PRICES[model]
    cache = u.cache_creation
    return (
        u.input_tokens * p["input"]
        + (cache.ephemeral_5m_input_tokens if cache else 0) * p["input"] * 1.25
        + (cache.ephemeral_1h_input_tokens if cache else 0) * p["input"] * 2.0
        + u.cache_read_input_tokens * p["cache_read"]
        + u.output_tokens * p["output"]
    ) / 1e6
```